Gym members type "3 sets of squats at 80 kilos" into a fitness app, and the backend on Claude Sonnet 5 makes the model call `log_workout` on every request instead of letting it choose. Pointed at Claude Sonnet 5.6, the same Messages API request comes back with an error.

Requiring a tool call this way is forced tool use, and Claude Sonnet 5.6 returns errors for it. The developer replaces the forced setting with `auto` and makes `log_workout` a strict tool. Using strict tools brings two more migration steps: handling output that fails the schema, and removing nonstandard keywords from that schema.

The replacement applies to code coming from Claude Sonnet 5, 4.6, 4.5 or 4, and from Claude Haiku 5.5 or 4.5. Migrations that start from Claude Sonnet 5.5 don't include this step.